Windsor.ai for Paid Media, a Claude marketplace plugin, offers reports specific to each ad platform. For Google Ads and Microsoft Ads, it reports search terms, keywords, impression share and Quality Score. For Meta Ads, it breaks results down by age, gender, country and placement, and it includes creative and lead metrics.